To make a request from the Anthropic TypeScript SDK fall under a named step of your service in an OpenTelemetry trace, run it while your span is the active one, and close that span in a `finally` block so it ends even if the request throws. The example sends a `user.message` event to an existing session through the SDK's beta namespace. Obtain a tracer with `trace.getTracer`, then call its `startActiveSpan` method.

```typescript
import { trace } from "@opentelemetry/api";

await trace.getTracer("my-service").startActiveSpan("summarize_issues", async (span) => {
  try {
    await client.beta.sessions.events.send(session.id, {
      events: [
        { type: "user.message", content: [{ type: "text", text: "Summarize the open issues" }] },
      ],
    });
  } finally {
    span.end();
  }
});
```